An archivist, Léa, keeps hundreds of transcripts on her desktop. She wants them sorted into new folders, a few lines corrected, and a summary saved as a PDF, and she wants to know whether Claude would have the means to touch those files at all.

With Desktop Commander, an extension from the Claude marketplace that gives Claude access to local files and the terminal, it does. The marketplace listing shows nine file and directory tools: `read_file`, `read_multiple_files`, `write_file`, `write_pdf`, `create_directory`, `list_directory`, `move_file`, `get_file_info` and `edit_block`. Their names line up with Léa's needs: `create_directory` and `move_file` for the sorting, `edit_block` for the corrections, and `write_pdf` for the summary. She describes the work in natural language after adding the extension.